A marketing lead signs in to Claude for PowerPoint, but his first request comes back "Access denied." His cloud engineer needs to decide whether to reissue credentials or change permissions.

In the Claude for M365 add-ins on a third-party platform, 403 Forbidden or "Access denied" means the token is valid but lacks the right permissions. What to verify depends on the connection path:

- On Amazon Bedrock, the IAM role needs `bedrock:InvokeModel` permissions.
- On Google Cloud Vertex AI, the user's Google account needs the Vertex AI User role on the project.
- On an LLM gateway, the token's scope should be checked with the IT admin, including which models the token may call.

An invalid or expired token produces a different error, 401 Unauthorized.